**Q: What's CodeWords? I saw the name come up in connection with Claude.**

CodeWords is a plugin listed in the Claude marketplace, at claude.com/marketplace/plugins/codewords. Its tagline there reads "Build AI agents and automations by chatting." The listing page carries an "Add to Claude" link, which opens in a new tab, and that is how you add the plugin to Claude. The listing describes CodeWords as a way to build, deploy, and run automation workflows and websites from a conversation, and it names the tools that the plugin supplies, including `deploy_service`, `run_workflow`, and `run_code`.